Quantifying and validating how AI affects learning outcomes was the aim of a university pilot of StudyFetch's software that was under way when Anthropic published its case study on the company. The pilot was part of StudyFetch's effort to expand its research initiatives by collaborating with institutions. The institution given as an example of those collaborations was Emory University.